Testing models for legal work at Harvey combined a benchmark, real product use and human review. Models were run on the company's proprietary BigLaw Bench, tried in real-world product environments, and assessed in an unstructured way by AI researchers and legal researchers alike. Anthropic's case study on Harvey's adoption of Claude calls this Harvey's three-pillar evaluation process.